**Custom tool input schemas and OpenTelemetry spans in Anthropic Python SDK 2.21.0**

Version 2.21.0 of the Anthropic Python SDK, released on 2026-12-14, made a change to its types and a change to its client. The types began accepting a plain map for a custom tool's input schema. The client began adding the refusal category to its OpenTelemetry spans, so that value is included in the span data the client produces.